A podcast-hosting service uses an agent to draft show notes after each upload. To find out when a run changes state, the developer keeps a worker that checks every active session over and over. She would rather have her server be told.

Webhooks in Claude Managed Agents do that. Anthropic sends a POST to an HTTPS endpoint that she operates when a session goes through a state transition. She registers the webhook in the Console.

Two properties shape her handler. First, the payloads are thin and contain IDs only, so the show notes are not in the request body. To see what happened, the handler can read the session's events with `GET /v1/sessions/{id}/events`. Second, the payloads are HMAC-signed, meaning each carries a keyed signature that her handler can check before acting on the request.